An estimator at a machine shop emailed a customer three questions about a bracket job, and a reply has arrived naming the material. She wonders whether to open a fresh record for it or just adjust her score by hand.

The customer-inquiry-intake skill in the Claude for Manufacturing plugin (anthropics/claude-plugins-official) does neither. It treats an answer as new source material, so the reply re-enters at step 2, extraction, and is pulled into the intake form like any other input, with its own source reference. The gaps register shrinks, and step 6 re-scores the bid/no-bid recommendation on the fuller picture.

The answer counts as a revision of the existing inquiry and never starts a new one. The skill uses the same mechanism it applies when a customer sends a revised RFQ (request for quote), so she ends up with one inquiry and no duplicate.